**`/resume` search: does word order matter?**

*I remember roughly what an old Claude Code conversation was called, but not the exact phrasing.*

Word order stopped mattering in Claude Code 2.1.359, dated January 5, 2027. That release improved the search in `/resume` so that it finds a conversation by the words of its title in any order. For a conversation titled "fix login redirect", for instance, searching for "redirect login fix" uses the same words in a different sequence and still finds it. The improvement concerned a conversation's title, so search with the words you recall from the title itself.